**How to Send a Fax and Manage Its Log with the Zoom Phone API**

The Fax tag of the Zoom Phone API has eight operations, according to the Phone reference in the partner-built Zoom plugin for Claude (anthropics/knowledge-work-plugins). The base URL is `https://api.zoom.us/v2`. Scope names are defined per operation, so check the Zoom API Hub operation page for the exact scopes before implementation.

1. **Upload a fax file.** Call POST `/fax/files` (operation ID `UploadFaxFiles`). This path has no `/phone` prefix, unlike the other seven Fax paths.
2. **Send a fax.** Call POST `/phone/fax/documents` (`SendEFax`).
3. **Find the fax logs.** For the account's logs, call GET `/phone/fax/logs` (`GetAccount'sFaxLogs`). For the logs of one extension, call GET `/phone/extension/{extensionId}/fax/logs` (`Getuser'sfaxlogs`). Both operation IDs contain an apostrophe.
4. **Read one log.** GET `/phone/fax/logs/{faxLogId}` returns its details (`GetFaxLogDetails`).
5. **Download the fax file.** Use GET `/phone/fax/logs/{faxLogId}/file/{fileId}` (`Downloadfaxfile`), which takes both a log ID and a file ID.
6. **Change the read status.** PATCH `/phone/fax/logs/{faxLogId}` updates the log's read status (`UpdateFaxLogReadStatus`).
7. **Remove the log.** DELETE `/phone/fax/logs/{faxLogId}` deletes it (`DeleteFaxLog`).

The eight calls in the same order:

```
POST   /fax/files
POST   /phone/fax/documents
GET    /phone/fax/logs
GET    /phone/extension/{extensionId}/fax/logs
GET    /phone/fax/logs/{faxLogId}
GET    /phone/fax/logs/{faxLogId}/file/{fileId}
PATCH  /phone/fax/logs/{faxLogId}
DELETE /phone/fax/logs/{faxLogId}
```